# Four mistaken assumptions about Claude's web search tool in the Messages API

The web search tool lets Claude look up current web content during a Messages API request. Each belief below leads to a bug in the application that reads the response.

**"My HTTP error handler will catch a failed search."** It won't. When the tool itself fails, for example by hitting a rate limit, the Claude API still returns status 200. The failure is recorded in the body, inside the `web_search_tool_result` block. A different case does produce an HTTP error: if an administrator has disabled web search for the organization, a request that includes the tool fails with a 400 `invalid_request_error`.

**"An empty result means something broke."** A search that ran correctly and matched nothing returns `"content": []`. A failure replaces the list with one object whose `type` is `web_search_tool_result_error` and which carries an `error_code`. A search with matches returns a list of `web_search_result` blocks.

**"If Claude called web search, the results are in this response."** Not always. A client tool is one that your own code executes. When Claude calls web search and a client tool in the same group of parallel tool calls, the API returns `stop_reason: "tool_use"` and holds the search back. Return the client tool results, and the search runs in the next request.

**"Showing sources is a matter of taste."** When API outputs are displayed directly to end users, citations to the original source must be included. If you first modify the outputs, which covers reprocessing them or combining them with your own material, display citations as appropriate based on consultation with your legal team.